**Maximum content size in MB** sets the most content that the Claude API sends in each span to an OpenTelemetry destination, the configured observability endpoint. The field is optional and appears under **Advanced** in the **Traces** section when **Span content** is **Full content**. The Claude Console fills it in based on the **Provider** you select, and you can change the number to fit what your observability platform accepts. Leaving it empty makes the API send as much as it allows.